**Why an srt session cannot grant its way to an excluded profile path**

Paths excluded from the user-profile read grant stay out of reach of a session's own grants in Anthropic Sandbox Runtime on Windows (alpha). Links, junctions, short names and case differences are resolved first, then the requested paths are compared with both the built-in and the added exclusions. The rule holds only while a profile grant is recorded; without one, the profile is unreadable by default. The check exists in `srt-win acl grant` as well as in `initialize()`, which grants nothing and rejects with `profile_exclusion_read_grant`.